`claude.ai/admin-settings/usage/claude-tag` is the page where an admin raises a Claude Tag spend limit, the cap on spending for Claude in Slack that is set for the organization or for a channel. Raising the limit there clears the message "You've reached a Claude Tag spend limit." The admin in question is whoever manages the organization's Claude account at claude.ai, who is not necessarily the Slack administrator.